Standalone documentation for Claude's file viewing and editing tool first appeared on March 13, 2025. The version that accompanied it had the same capabilities as the one before it, which had been released in October 2024 as `text_editor_20241022`. The difference was its target model, since the newer version was optimized for Claude Sonnet 3.7. That release of the text editor tool was `text_editor_20250124`.